A user who has just pressed a button expects a response, while a user who has only watched an app appear doesn't. For that reason, an MCP App rendered in Claude should message Claude only in reaction to a click or a key press inside its view, the rendered copy of its UI. Load time and timers are the wrong triggers. A shopping list app, for example, waits for a click on its dinner-planning button, and the click handler is where `app.sendMessage` runs.